# State ledger: what an `org:admin` login with the `ant` CLI changes, and how to reverse it

An interactive session for the Claude Admin API alters both the `ant` profiles (named sets of login settings and credentials) and the current shell.

```bash
ant profile list
ant auth login --profile admin --scope "org:admin" --base-url https://api.anthropic.com
ant profile set base_url https://api.anthropic.com --profile admin
unset ANTHROPIC_BASE_URL
export ANTHROPIC_AUTH_TOKEN=$(ant auth print-credentials --profile admin --access-token)
```

| State | Why it is handled this way | Reversal |
| --- | --- | --- |
| Active profile | `ant profile list` shows it with `*`, so record it before logging in | Run `ant profile activate` with the recorded name; choose another profile if nothing was marked or `admin` was |
| `admin` profile | A separate profile keeps everyday commands from running with elevated access | Switch away from it as above |
| Base URL of `admin` | A profile that already exists keeps the base URL from its first login, so it is set explicitly after the login | It is set on the `admin` profile only |
| `ANTHROPIC_BASE_URL` | A proxy or gateway named there would get the admin token, so it is cleared before the export | Set it again if it was set, or close the shell |
| `ANTHROPIC_AUTH_TOKEN` | It holds the `org:admin` token | `unset ANTHROPIC_AUTH_TOKEN`, before activating the other profile |

Two rows have consequences that are easy to miss. While `ANTHROPIC_BASE_URL` stays unset, every call from that shell bypasses the proxy or gateway. And on a machine with no other profile to activate, the exit is `env -u ANTHROPIC_BASE_URL ant auth logout --all`. That command deletes all profiles and all credentials, so it is wrong wherever another profile exists.